**Unblocking a package registry in Claude Code auto mode**

Claude may try to reach a package registry your team relies on and get blocked by the server-side classifier, with a broad policy name in brackets as the stated reason. In Claude Code auto mode, where that classifier reviews tool calls in place of routine prompts, a block against a trusted destination is fixed by declaring the destination trusted. The place to list it is the `autoMode.environment` setting.